The verify skill, stored at `.claude/skills/verify/SKILL.md` in the GitHub repository anthropics/claude-agent-sdk-python, is a set of instructions for driving that repository's build and release scripts end-to-end without touching the network. Its description says to use it when verifying changes to any of four files: `scripts/download_cli.py`, `scripts/build_wheel.py`, `scripts/update_cli_version.py` or `scripts/_cli_version_validation.py`. The skill's front matter gives its name as `verify`.